**Sections of AI Fluency for Scientists (beta)**

AI Fluency for Scientists (beta), a Claude Academy course, is organized into six sections, in this order:

1. Lay the groundwork
2. Give AI the context and goals it needs
3. Build good habits for working with AI
4. Learn to work agentically
5. Find the edge of Claude's evolving capabilities
6. Set benchmarks for the progress that matters to you